**Q: We have a big stack of contracts and need the same handful of questions answered for each one. Can Clio's Claude plugin handle that as a batch, and what do we get back?**

It can. The Clio plugin for Claude reviews documents at scale by asking the same questions across a set of contracts or filings. The result is a review table with one row per document and one column per question. If you asked four questions across thirty contracts, for instance, each contract would have its own row and each of the four questions its own column. The plugin's tools include one named `read_review_table`. Clio Work is required, and available features depend on your plan.